A platform lead at a game studio is designing a dashboard that slices Claude token usage by many attributes. Her draft has seven columns in one query, and she needs to know which breakdowns exist and how many fit together.

The `group_by[]` parameter of the Claude API's beta endpoint `GET /v1/organizations/analytics/usage` accepts at most 5 dimensions per request, so seven must be trimmed or split. The choices are `actor`, `actor_type`, `agent_id`, `api_key_id`, `claude_project_id`, `claude_tag_category`, `claude_tag_user_id`, `context_window`, `deployment_id`, `environment_id`, `inference_geo`, `model`, `organization_id`, `product`, `rbac_group_id`, `service_tier`, `session_id`, `slack_channel_id`, `speed`, `user_profile_id` and `workspace_id`.

```
GET /v1/organizations/analytics/usage?starting_at=2026-03-01T00:00:00Z&group_by[]=workspace_id&group_by[]=model&group_by[]=product&group_by[]=service_tier&group_by[]=speed
```

She needs an API key with the `read:analytics` scope or an Admin API key. Organizations with HIPAA readiness enabled cannot use the endpoint and get a 400.